The Deploy on AWS plugin in the Claude marketplace addresses security at two points in its workflow. While generating Infrastructure as Code (CDK/CloudFormation), it applies security defaults to the code it produces. Later, ahead of execution, it runs a security check, and that check happens before every deployment to AWS, not only the first one.